A local-history archive runs an agent that dates old photographs. It writes very little, yet it works for five hours, searches the web 150 times and uses up its $3 limit sooner than the volunteer developer expected.

A session budget in Claude Managed Agents (beta, header `managed-agents-2026-04-01`) is compared with the session's list cost, a running total at public list rates with three parts:

- model tokens, at the list price of whichever model served them
- web searches, at $10 USD per 1,000 searches
- session running time, at $0.08 USD per hour

For this job, 150 searches cost $1.50 and five hours of running time cost $0.40. That is $1.90 of a `"300"` cent cap, leaving $1.10 for tokens. The developer should add expected searches and hours to the token estimate when choosing `max_list_cost`, or raise the cap on the paused session to resume it.